**Case study: the word game that wanted a recap panel**

A small studio built a word-guessing game on Claude Sonnet 5.6. The system prompt names the secret word and tells Claude never to reveal it. Long sessions rely on threshold compaction, a beta feature of the Claude Messages API (header `compact-2026-01-12`, edit type `compact_20260112`) that swaps older turns for a summary stored in a `compaction` block.

The designer proposed printing that summary on screen as a recap for players. Her argument was that on Claude Sonnet 5.6, as on Claude Opus 5.6, the default summarization prompt already tells Claude to leave out values that the system prompt or system messages say not to reveal.

The engineer declined for two reasons. First, the instruction is no guarantee: a summary can still include confidential values, so it should be withheld from end users. The secret word could appear in the panel.

Second, the text is written for Claude's continuation of the task. Default prompts differ between models, yet each asks for a summary inside `<summary></summary>` tags holding what is needed to go on in a future context window. One default describes the history as a partial transcript of the initial task, explains that the summary exists for continuity because the raw history may be unavailable and will be replaced, and asks for state, next steps, learnings and anything else helpful.

The designer then asked whether a custom `instructions` string would make the panel safe. It would not. On these two models a custom prompt has to restate the default's guidance itself: omit the protected values, keep the rule that protects each one, and allow what the user shared, such as a player's earlier guesses. The warning about showing the summary applies afterward just the same.